After hand-editing the Claude Desktop settings that his library agency pushes to staff computers, Wen tests one machine and finds this line in `main.log`: "Managed configuration is invalid; local settings are disabled until it is fixed". The same text can appear in the app's diagnostic report.

For a device being connected to Claude for Government, this message means Claude Desktop detected a managed profile but could not read any of its values.

The diagnostic report shows Wen what went wrong. From **Help**, he chooses **Troubleshooting**, then **Generate Diagnostic Report**, and clicks **Export to file**. Inside the saved `.zip`, `managed-config.txt` lists anything the app could not parse under `Parse errors`. Wen corrects those entries in the profile and redeploys it. Since managed configuration is read at launch, he fully quits and reopens the app to test the result.